**Worked example: an audio-driven build with the TouchDesigner plugin**

Suppose an artist wants audio to drive a parameter in a TouchDesigner project and also wants a table of values stored in it. The TouchDesigner plugin from the Claude plugin marketplace is made for building and refining projects like this with Claude. Here is how the request maps onto the plugin's requirements and skill descriptions.

**Setup.** The artist needs TouchDesigner installed, with the tdmcp.tox component running in it. The plugin's listing also warns that Claude gets full control of the allowed project and runs Python on the artist's computer that can reach files, the network and other programs.

**Conventions.** As on every TouchDesigner task, td-general is to be loaded before any other td- skill.

**Plan.** Several operators are involved, so td-build-planning applies, since it is meant for use before any multi-operator build. Planning here means scouting the networks, choosing the operators, allocating positions for them and phasing the work.

**Audio control.** The audio part falls to td-chop-family, which builds CHOP chains for audio, LFOs, animation and data-driven control. Both of its conditions are met in this case: CHOPs are being created, and a parameter is being driven from them.

**Table.** Storing the values brings in td-dat-family, the skill for DAT operations, which is to be used whenever a DAT is created or populated. Table data is one of its four named topics. The other three are Python callbacks, parameter execute and CHOP execute, so the same skill would apply if the artist later asked for a callback.